**`dreams.archive` and `dreams.cancel` (Anthropic TypeScript SDK, beta)**

`client.beta.dreams.archive` archives a dream by sending POST /v1/dreams/{dream_id}/archive. `client.beta.dreams.cancel` cancels a dream by sending POST /v1/dreams/{dream_id}/cancel. The two beta methods have matching signatures: the dream ID comes first, a request parameters object (`{ ...params }`) comes second, and the value returned is a `BetaDream`.

```ts
client.beta.dreams.archive(dreamID, { ...params }) // -> BetaDream
client.beta.dreams.cancel(dreamID, { ...params })  // -> BetaDream
```